A knowledge manager at a litigation firm is documenting a research workflow for colleagues. She needs to write down how the finished report is obtained and whether anything else must happen afterwards.

For Westlaw Deep Research, the steps are set by the `cocounsel-legal:deep-research` skill in the CoCounsel Legal plugin (anthropics/claude-for-legal repository). Once the status is "complete", the skill has Claude fetch the final report with the identifier that was saved when the research started:

```
legal_research_get_deep_research_report(conversation_id)
```

The report is the `answer_text` field of what comes back. The skill treats it as the final output of the research lifecycle, which runs start, poll, report, and it says that no further tool calls are required. Claude's remaining job is to present the contents of `answer_text` to the user verbatim.